Creating a user profile, looking one up by id, and listing profiles are all handled in one place in the Claude API TypeScript SDK. A developer searching the beta namespace for these calls is looking in the wrong spot, since user profiles are non-beta. The three operations map to `.create(...)`, `.retrieve(id)` and `.list()`, and the namespace that holds them is `client.userProfiles`.